**We always send `force: true` so tools die right away. Good practice?**

*Our on-call playbook for self-hosted Claude Managed Agents forces every stop, on the theory that it aborts the agent's current command immediately.*

That theory is mistaken. On the beta endpoint `POST /v1/environments/{environment_id}/work/{work_id}/stop`, `force: true` changes when the work item's state flips: the item is marked `stopped` at once, with no wait for the worker to confirm the shutdown.

A tool call already running ends no sooner. Forced or graceful, the worker finds out about the stop on its next heartbeat. So after a forced stop, a `stopped` state can appear while the call is still in flight. A graceful stop shows `stopping` until the worker confirms.